A real-estate listings company runs self-hosted Claude Managed Agents on Google Kubernetes Engine (GKE) 1.35. Its engineers know that the sandboxes need a newer API, and they want both the old and new versions available while they convert things.

Step 1 of the move from Agent Sandbox `v1alpha1` to `v1beta1` provides that. A cluster earlier than 1.36.3-gke.1767000 is upgraded to that version or to a later 1.36 version, where GKE serves both APIs.

This step closes off one way back. GKE can't return to 1.35, and 1.35 is what a rollback to self-hosted release 0.16.0 or earlier needs. If the company recently came from 0.16.0 and might still want to go back, it should settle that question before touching the cluster version. Sandboxes can also stop working from this upgrade until the move ends, so the team continues as soon as the `v1beta1` resources can be listed without error.